Researchers at a small think tank complain that outside material they used to have in their Claude chats has stopped showing up. Noor, who looks after their tools, wants to learn whether somebody unplugged or altered the connection. That connection is a sync source, which brings external content into Claude chats, and the Claude Compliance API records its changes in three activity types.

```
GET /v1/compliance/activities?activity_types[]=claude_chat_sync_source_created&activity_types[]=claude_chat_sync_source_updated&activity_types[]=claude_chat_sync_source_deleted
```

`claude_chat_sync_source_created` means that a sync source was connected. `claude_chat_sync_source_updated` means that its configuration was changed. `claude_chat_sync_source_deleted` means that it was disconnected from Claude chats. Noor looks for the last two and pages through the results until `has_more` is `false`.